A startup selling an AI contract-drafting tool plans to let customers pay for their own Claude usage starting Monday, and on Friday nobody has touched the DNS settings. That timing is risky. The startup's app uses Linked billing, part of Claude Platform OAuth (beta), in which customers link their organizations and Anthropic charges them for requests the app bills to them. Publishing such an app can require a DNS TXT record that proves control of the app's domain, and a DNS change can need as long as 48 hours to take effect.

The team doesn't have to wait for the publishing dialog to get that record. The checklist on the app's page in the Claude Console has a **Prove your domain** step, where they can set the homepage and collect the record early, well ahead of the launch date.